**What is per-message effort, and where does the message go?**

*A teammate mentioned dialing Claude's effort up mid-chat "with a system message." Is that an instruction written in prose, like "try harder"?*

It's a setting. Per-message effort, a beta feature of the Claude Messages API, works by placing `output_config.effort` on a `role: "system"` message inside `messages`, which changes the effort level partway through the conversation. No text is needed. A system message with empty `content` that sets only effort has looser placement than one carrying content: it can follow any turn. It does have to come after everything you have already sent, so append it and don't slip it into earlier history. One catch applies when it sits beside a system message that carries content. Consecutive system messages are judged together, and the stricter placement rule for content then applies.